The retention period that governs a local session in the Claude Compliance API is the one that applies to the organization that ran the session. (Local sessions are those on users' machines.) After all of a session's activity has aged past that period, two endpoints stop returning it: `GET /v1/compliance/apps/sessions/local/{session_id}` and `GET /v1/compliance/apps/sessions/local/{session_id}/messages`. Each answers with status 404, type `not_found_error`, and the message `Local session not found.`, which is also used for other causes.